An enabled Claude Code plugin is part of every session, not only the ones where you use it. For each skill, agent, and command that Claude can invoke on its own, the name and description sit in Claude's context on every turn so that Claude knows it exists. Those tokens count toward your usage and leave less room in the context window, even in sessions where nothing from the plugin runs.